**Changing or disabling goal check-ins in Claude Code**

After background work has kept an active goal waiting for 30 minutes, Claude Code by default asks Claude to check on it. That wait can be set as long as one week (`10080` minutes), or check-ins can be switched off with `0`, through the environment variable `CLAUDE_CODE_GOAL_CHECKIN_MINUTES` in v2.1.234 or later. Values like `1.5`, `45m` or `20000` aren't valid: Claude Code accepts only whole minutes in plain digits within the limit, and otherwise goes back to 30.

```bash
export CLAUDE_CODE_GOAL_CHECKIN_MINUTES=0
claude
```